**Making PKCE strings URL-safe in Swift**

Standard base64 output contains "+", "/" and "=" characters, and the Swift sample in the Zoom plugin's guide to PKCE (Proof Key for Code Exchange) rewrites them to get a URL-safe string. A hyphen replaces each plus sign, an underscore replaces each slash, and the equals-sign padding is dropped. The sample, held in Anthropic's knowledge-work-plugins repository, treats the secret `code_verifier` and the hashed `code_challenge` the same way, using three calls to `replacingOccurrences`.

```swift
let challenge = Data(hash).base64EncodedString()
    .replacingOccurrences(of: "+", with: "-")
    .replacingOccurrences(of: "/", with: "_")
    .replacingOccurrences(of: "=", with: "")
```